**`CLAUDE_CODE_DISABLE_EXPERIMENTAL_BETAS` and proxies**

`CLAUDE_CODE_DISABLE_EXPERIMENTAL_BETAS=1` drops all beta headers from Claude Code's requests. It is one of two remedies for a change in version 2.1.347, which made Bedrock, Google Cloud and Claude apps gateway requests carry one more beta header. If a proxy refuses that header, either let the header through or use the variable:

```
CLAUDE_CODE_DISABLE_EXPERIMENTAL_BETAS=1
```